**Cost Basis Inventory (TRES Finance report)**

Cost Basis Inventory is a TRES Finance report giving a sub-transaction level view of how each acquisition builds the cost basis stack. It has the API type `COST_BASIS_INVENTORY`, belongs to Cost Basis Reports, and consists of one raw_data tab with 11 columns, including TX Hash, Sub TX Index, Acquisition Date, Quantity, Unit Cost, Total Cost, Is Taxable and Is Internal Transfer. The tres-report-advisor catalog in the TRES Finance plugin for Claude Code lists three uses: verifying that all acquisitions are tracked, auditing that internal transfers are paired correctly, and tracking non-taxable inflows.